**Before pointing delivery at the shared bucket**

Every engineer at a furniture-assembly help app can browse the team's general-purpose bucket, and one of them proposes sending safety-related conversation copies there for convenience. He assumes only the rare escalated exchange would appear.

Under Enterprise Frontier Safeguards (EFS, in beta), that assumption doesn't hold. Transcripts are copies of prompts and responses, and Anthropic writes them in a form the team can read. They might include requests that never lead to a Safety Case, the record that carries details such as status, policy categories, and any enforcement action taken.

Ordinary conversations about shelves and screws could therefore be readable in that bucket. Before selecting one under **Safety Case and Transcript storage** on the workspace's **Enterprise Frontier Safeguards** card, the team decides who can read it. Safety Cases go to the same bucket, so the decision covers both.